Students using a flashcard generator sometimes see "Let me look that up" where their finished deck should be. The app guesses which Claude reply is the last one by scanning its wording, and the developer fears that an automatic loop would hide the ending even further.

The Claude API SDK tool runner (beta) makes the ending easier to find than a manual loop does. Its iteration finishes when Claude stops calling tools, and the last message it yielded is the final response. The developer can keep a reference to each message as it arrives and display whichever one is held when iteration ends.

If the intermediate turns aren't needed, most SDKs have a one-shot variant, with names such as `runner.until_done()`, `runner.runUntilDone()` or `RunToCompletion()` depending on the language. Setting `max_iterations` bounds the whole loop.